At a small recruiting agency, Sofia handles each application the same way: label it, clear it from the inbox and send the candidate an acknowledgment. Her colleague Nils wants to turn that routine into one click in the Claude Agent SDK email-agent demo.

The `ActionContext` object given to a TypeScript action handler (the function run on click) has direct operations that take an email ID: `archiveEmail`, `starEmail`, `unstarEmail`, `markAsRead`, `markAsUnread`, `addLabel(emailId, label)` and `removeLabel(emailId, label)`.

For outgoing mail, `sendEmail` requires `to`, `subject` and `body`, accepts optional `cc`, `bcc` and `replyTo`, and returns `{ messageId }`.

```typescript
await context.addLabel(params.emailId, "Applications");
await context.markAsRead(params.emailId);
await context.archiveEmail(params.emailId);

const { messageId } = await context.sendEmail({
  to: params.recipient,
  subject: "Application received",
  body: "Thank you for applying. We will be in touch."
});
```